On streaming requests, the Anthropic SDK's refusal-fallback middleware doesn't guarantee a resend. This built-in middleware, once registered, sends a declined `client.beta.messages` request (Python spelling) again to a fallback model when the result is `stop_reason: "refusal"`. When the request is streamed, however, it can return the refusal to your code without sending the request again, and this can happen even when a fallback model remains.